# Code review: mixed-up source types in a Claude Code marketplace rollout

A change set touches two kinds of object: plugin sources, which say where a plugin in `marketplace.json` comes from, and marketplace sources, which say where `marketplace.json` comes from.

**Plugin source using `git`**

```json
{ "source": "git", "url": "https://git.example.com/team/linter.git" }
```

`git` is only a marketplace source type (`url`, `ref`, `path`, `sparsePaths`). A plugin cloned from a git URL uses `"source": "url"`, with `url`, `ref`, and `sha`. In a marketplace source that same word means a direct link to a `marketplace.json`, with `url`, `headers`, and `headersHelper` (v2.1.238 or later for `headersHelper`).

**Plugin source using `github` with `path`**

```json
{ "source": "github", "repo": "acme/tools", "path": "linter" }
```

The plugin form of `github` accepts `repo`, `ref`, and `sha`. `path` and `sparsePaths` belong to the marketplace form, alongside `repo` and `ref`.

**Blocklist entry in `blockedMarketplaces`**

```json
{ "source": "github", "repo": "acme/old-plugins" }
```

The author asks whether `claude plugin marketplace add https://github.com/acme/old-plugins` gets around this. That input builds a `git` source, as do `user@host:path` URLs and `http://` or `https://` URLs that end in `.git`, contain `/_git/`, or name a gitlab.com repository, with `#ref` pinning a ref. The entry holds, because a `github` block also covers a `git` URL to the same repository. A `git` block likewise covers other spellings of one github.com repository.

A hosted link that matches no git form builds a `url` source, and a `url` block applies to that same URL. `file` and `directory` blocks apply to the same path.